A bioinformatics engineer has built a fixed pipeline that searches once, summarizes the results and stops. A colleague suggests letting the system decide its own next step, and the engineer wants evidence that the extra complexity is worthwhile.

FutureHouse, which builds Claude-powered scientific agents, offers an argument and a result. Skarlinski of FutureHouse said that many scientific problems involving literature or many data sources are nonlinear: a researcher thinks of a subhypothesis, evaluates the quality of the information found, and perhaps runs a different search afterward. "This process is fundamentally agentic. You can't do it with a linear workflow," Skarlinski said. According to Anthropic's case study, FutureHouse's controlled studies showed that removing the agentic step "statistically significantly decreases the output accuracy of questions" compared to its full agent system.